An operations director tracks two things: how long repairs take and what stoppages cost. She asks which part of Anthropic's Claude for Manufacturing plugin speaks to each. The `breakdown-to-next-report` skill is Chain 4 of the plugin, and it links two member skills:

`breakdown-diagnosis` → `daily-production-report`

Each member owns one metric. MTTR, mean time to repair, is owned by `breakdown-diagnosis`; the skill notes that the largest component of MTTR is usually working out what is wrong, not the repair itself. Downtime cost visibility is owned by `daily-production-report`, which prices downtime against the configured cost-per-hour on every run. For repair time she looks to the diagnosis skill, and for cost she looks to the daily report, where the dollar or other currency figure depends on the cost-per-hour that has been configured.